# Where and how a Claude Code champion shares discoveries

A champion is the engineer on a team who uses Claude Code well, talks about it openly and makes it easy for colleagues to follow. Anthropic's Claude Code champion kit gives this person a rule about placement: post wherever the team already reads. Examples belong in the path of normal work, and the champion should not build a new destination that colleagues must remember to visit.

Four locations meet that test, and each has its own purpose and format.

A `#claude-code` channel or a general engineering channel suits discoveries, prompts and "today I learned" moments. The post is a screenshot with one or two sentences of context.

Pull-request descriptions demonstrate the approach on real code that reviewers are already reading. A single line is enough, such as "Claude and I did this refactor; happy to walk through the approach."

Standups and weekly written updates normalize usage with leads and skip-level managers. One sentence describing one concrete outcome does the job.

The team wiki or internal documentation holds durable patterns, custom skills and examples of `CLAUDE.md`, the file that records a repository's conventions for Claude Code. These go on a short page, linked from the channel topic so that it stays discoverable.

Brevity runs through all four formats. The kit treats a screenshot with a single line of context, or a brief before-and-after description, as generally the right level of detail, short enough that someone scrolling past still absorbs the point. The reasoning comes from how people read: a long write-up tends to be saved for later and forgotten, whereas a short post with a screenshot tends to be copied and tried.